`gs://<bucket_name>/<organization_id>/safeguards-data/slab/` is the Cloud Storage location you list to test customer-owned storage in Enterprise Frontier Safeguards (EFS, in beta), which keeps a workspace's Sealed Safety Data in your own cloud account. Both placeholders come from your apply command. First send the workspace test requests that contain no sensitive data, using a credential for that workspace if you're on Claude Platform. Then run:

```bash
gcloud storage ls gs://<bucket_name>/<organization_id>/safeguards-data/slab/
```

A listing with objects means Sealed Safety Data is arriving. It says nothing about delivery of Transcripts or Safety Cases.